**How the end-to-end judge works in the Claude Cookbook RAG guide**

Retrieval augmented generation (RAG) lets Claude answer domain-specific questions by drawing on a knowledge base. The Claude Cookbook guide "Retrieval augmented generation", published on July 2, 2024, measures such a system in two ways: it scores the retrieval pipeline, and it separately scores the final answers. The second measurement is the end-to-end evaluation.

Each test question has a reference, called the Correct Answer. The RAG pipeline produces a Generated Answer, and a second model, the judge, compares the two. In the recorded run, Claude 3 Haiku wrote the answers and Claude 3.5 Sonnet judged them. The verdict arrives as XML with an explanation followed by a true or false value:

```xml
<content>
<explanation>...</explanation>
<is_correct>true</is_correct>
</content>
```

A failing answer carries `false` in the `is_correct` element.

Claude 3.5 Sonnet graded on substance. Answers that were shorter than the reference, longer than it or phrased another way all passed, provided that they contradicted nothing in the Correct Answer and omitted nothing critical.

The evaluation covers 100 questions and reports running accuracy along the way. Level 3 of the guide combines summary indexing with re-ranking, and its recorded run printed this line near the end:

```
Processed 90/100 questions. Current Accuracy: 0.8000
```

Questions around that point took roughly 5 to 6 seconds each. These figures belong to the Claude 3 Haiku and Claude 3.5 Sonnet pairing, so a re-run on current models will give different absolute values.